An operations coordinator at a small delivery firm is weighing a tool for phone alerts. Sending alerts is only part of what she needs. She also wants to follow alerts that are publicly available, control who has access, look back at what was sent, and keep an eye on consumption.

The Vybit Notifications plugin, which integrates Claude with the Vybit notification platform, lists all four. Beyond creating vybits (Vybit's term for notification endpoints) and triggering push notifications, it can browse and subscribe to public vybits, manage access permissions, view notification logs, and monitor API usage. Her wish to follow public alerts matches browsing and subscribing, her access question matches permission management, her look back matches the notification logs, and her consumption check matches API usage monitoring. The plugin is added from its Claude marketplace page through "Add to Claude."